**My script reads `claude_code_daily_active_user_count` from Claude's activity summaries, but the key isn't in the response at all. Wrong name?**

The name is right, but the field is optional. The Claude API's Get Activity Summaries endpoint (`GET /v1/organizations/analytics/summaries`, Claude Enterprise plan, `read:analytics` scope) omits its per-product counts while the per-product breakdown is not enabled for your organization, so your code should tolerate a missing key.

With the breakdown enabled, the prefix identifies the product: `chat_` for claude.ai chat, `claude_code_` for Claude Code and `claude_design_` for Claude Design. Each prefix is followed by `daily_active_user_count` for the day, `weekly_active_user_count` for a rolling 7 days, or `monthly_active_user_count` for a rolling 30 days, as in `chat_weekly_active_user_count`.